**Q: Maybe I'm being paranoid, but I've been validating every argument Claude sends to my local MCP server as if a stranger had typed it. Is that the right instinct, given that the user trusts Claude?**

Yes, that is the right instinct. The security reference of the `build-mcpb` skill, in Anthropic's `mcp-server-dev` plugin, says tool inputs are untrusted even though they come from an AI the user trusts.

The reason it gives is prompt injection. A prompt-injected web page, the reference warns, can make Claude call your `delete_file` tool with a path you didn't intend. The stakes are high for a server packaged as an MCPB bundle, because it has no sandbox and runs with the user's full privileges while Claude drives it.